Deciding the order of technical and documentation work for Claude Code and Claude Cowork is easier once a founder knows what enterprise buyers would find missing. Three accounts serve as the benchmark: either the most demanding prospects or three ideal customers. For each, Claude is asked which documents, service-level agreements and support infrastructure procurement would want to see ahead of a multi-year contract, and what the startup lacks today. Anthropic's Founder's Playbook recommends this gap analysis to founders at the Scale stage.